# Design note: administrator controls over locally loaded Claude Code plugins

Claude Code offers several ways to run a plugin straight from disk with no marketplace, and an administrator can close them through managed settings. A developer whose plugin won't load should know which controls exist.

**Session loading.** The `--plugin-dir` flag loads a plugin for one session. For cases where the flag can't be added, the `CLAUDE_CODE_PLUGIN_DIRS` environment variable takes absolute plugin paths, on Claude Code v2.1.280 or later. Managed settings are able to turn off the flag and the variable. A separate limit applies to the variable: neither project settings nor local settings can set it.

**Skills-directory loading.** A folder under `~/.claude/skills/`, the personal skills directory, becomes a skills-directory plugin once it contains `.claude-plugin/plugin.json`. Such plugins need no flag and no install step, because Claude Code picks them up as each session starts. An administrator can block this whole category.

**What a developer sees.** The shell command `claude plugin list` normally accounts for local plugins. It gives session-only plugins one section and skills-directory plugins another, and beside each it prints `Status: ✔ loaded` or the error that prevented loading. To have the command cover a plugin still in development, put the flag first:

```bash
claude --plugin-dir ./my-first-plugin plugin list
```

Silence is a distinct signal from an error. If a plugin sits in a skills directory, is absent from the `claude plugin list` output, and produces no error there or in the session's `/plugin` manager, the next thing to check is whether managed settings block skills-directory plugins.